**Q: The profile has both `bootstrapUrl` and working inference settings, yet Claude Desktop won't let anyone start a session while the bootstrap server is offline. Why doesn't it fall back?**

Check whether your bootstrap server last named a different connection from the one in the device's own configuration. A device can set both `bootstrapUrl` and a connection to an inference provider. If the two connections differ, Claude Desktop 20.24353.0 or later waits at launch for a valid connection from your server instead of using the device's.

While the app waits, users can't start sessions and scheduled tasks don't run. Connections differ when they name a different provider, address, region, project, or workspace, for example.